**Q: Why does everyone say to keep production out of the EFS project? Sounds overly cautious to me.**

There's a concrete failure behind that advice: requests from the project can be refused while setup is under way. If the project already carries production traffic, those are the requests at risk.

So when you prepare to offer Enterprise Frontier Safeguards (EFS, beta) on Claude models on Google Cloud (Google managed), choose a Google Cloud project that has no production traffic, and reserve it for end customers who use EFS. End customers are the customers your company serves Claude to. Decide before you link the project in Anthropic's Verification Portal, since you can't unlink a project yourself afterward.